Three files hold the version of Anthropic's TypeScript SDK: `package.json`, `src/version.ts`, and `.version-manifest.json`. As for who writes which code, files owned by the generator are not purely generated, since `src/client.ts` and files in `src/core/`, `src/internal/`, and `src/resources/` are among those that mix in custom code. The generator leaves `src/lib/` and `examples/` alone, as both are written by hand. This layout is described in `CLAUDE.md` in the anthropic-sdk-typescript repository.